**Decision record: we won't rely on a one-time probe of Claude Haiku 5.5**

**Status:** accepted.

**Context.** Claude Haiku 5.5 has preserved thinking. A returned thinking block fails the Claude API's prefix check when `system`, `tools`, or an earlier message changed after Claude produced it. On this model, a failing request may get a 400 error or no error.

**The probe we ran.** We took a conversation containing a Claude Haiku 5.5 thinking block and added a system prompt. We then sent it to Claude Haiku 5.5 with the beta header `thinking-binding-controls-2026-08-01` and no `prefix_mismatch_behavior`. Three results were possible:

- A 400 error with the words `bound to a different conversation` would mean the error case.
- A 200 response listing `thinking_mismatch_allowed` entries in `input_transformations` would mean the no-error case.
- A 200 response with an empty array would mean that no block failed, so the probe showed nothing and we should verify that the thinking block is present and from that model.

We received the 400 error.

**Proposal rejected.** One engineer suggested handling only the 400 error and leaving the setting unset. The probe describes the request we sent and guarantees nothing about later ones. Leaving the setting unset would oblige us to handle both the error and failing thinking that reaches the model.

**Decision.** Every request sends the beta header with `thinking.block_binding.prefix_mismatch_behavior` set to `"error"`. Each failure is then a 400 error that names the first invalid block, which we catch in code. An omitted or `null` value would leave the outcome to the model.